A genealogy research tool strips all earlier reasoning out of a conversation by hand before passing it from Claude Fable 5.1 to Claude Fable 5. Its author assumes that the Claude API would refuse reasoning that the older model cannot read.

That filter is unnecessary. The API runs a model check on each replayed `thinking` block, asking whether the current model reads blocks from the model that wrote it. The check has no error setting. As of 2026-09-03, an unreadable block is dropped from that call and the request goes through. With the beta header on, each drop is reported like this:

```
{"type": "thinking_dropped", "reason": "model_binding_mismatch", "path": ...}
```

The API never edits the client's `messages` array, so the blocks remain in the stored history. Keeping that history intact also lets Claude Fable 5.1 read every block again when the conversation returns to it.